Reading a Zoom Phone account's settings uses the OAuth scope `phone:read:settings:admin` or `phone:read:settings:master`, and changing them uses `phone:update:settings:admin` or `phone:update:settings:master`. The account policy has its own pair: `phone:read:policy:admin` or `:master` fetches its details, and `phone:update:policy:admin` or `:master` changes it. All four mappings appear under the Settings heading for Zoom Phone in `granular-scopes.md`, the reference file of the Zoom plugin in the anthropics/knowledge-work-plugins repository.